**`user_config` in an MCP Bundle manifest**

`user_config` is a section that a developer can define in `manifest.json`, the required metadata file of an MCP Bundle (`.mcpb`). An MCP Bundle is a zip archive that packages a local MCP server as a desktop extension. When the manifest defines `user_config`, Claude Desktop automatically generates a settings UI for that extension.